Anthropic keeps holding the key that decrypts a stored website password until you complete the passkey locking step, even if you have already begun moving the login away from "Always allow." Completing that step is therefore part of returning to "Ask every time" in Claude's saved logins. A mode change in either direction requires your passkey and may ask for the password once more. You make the change in Settings > Capabilities > Saved logins; the feature is a gradual US beta for Pro, Max, and Ultra plans.